`forceLoginMethod` is a Claude Code managed setting recommended for organizations preparing for the HIPAA configuration on Claude Enterprise plans. Set to `"claudeai"`, it directs developers to claude.ai sign-in instead of Claude Console:

```json
{
  "forceLoginMethod": "claudeai"
}
```

The key has a second effect. While `forceLoginMethod` or `forceLoginOrgUUID` is set, Claude Code refuses sessions that authenticate with `ANTHROPIC_API_KEY`, `ANTHROPIC_AUTH_TOKEN`, or `apiKeyHelper`. Some sessions, such as Claude Console sign-ins and federation credentials, can still run without the HIPAA configuration even with this key deployed.